`startAudio()` is the call that the Zoom plugin's Video SDK troubleshooting reference gives as the solution when a Zoom Video SDK user can't hear others. The possible cause listed for that issue is that audio has not been started. The Zoom plugin is a partner-built Claude plugin for planning, building and debugging Zoom integrations, and this entry appears in the reference's "No Audio" table.

```
startAudio()
```